**Fields of `DiscoverResult`**

`DiscoverResult` is what a Model Context Protocol (MCP) server returns for a `server/discover` request in specification version 2026-07-28. Five fields are required: `resultType`, `supportedVersions`, `capabilities`, `ttlMs` and `cacheScope`. Two are optional: `_meta` and `instructions`. The index signature on the last line means the object also allows additional keys.

```ts
interface DiscoverResult {
  _meta?: ResultMetaObject;
  resultType: string;
  supportedVersions: string[];
  capabilities: ServerCapabilities;
  instructions?: string;
  ttlMs: number;
  cacheScope: "public" | "private";
  [key: string]: unknown;
}
```